`claude_plugin_archive_accessed` is an event in the Compliance API Activity Feed. It can be recorded when the archive of a member-owned plugin is downloaded through the Claude Enterprise Plugins API. The event identifies the API key (as `api_actor`), the plugin and its marketplace, the version, and the member who owns the plugin. All of these appear by ID, and the event contains no names. Downloading the same archive again can add one more event each time.